A tool of yours that calls a model itself gets no fallback from the outer Claude API request, since the setting is scoped to a single request. Inside that request, a model that takes over after a refusal keeps access to the advisor tool, the MCP connector and server tools. From the takeover onward, images from MCP tools are omitted without any error to signal it. The setting with this scope is `fallbacks`, the field of the server-side fallback beta.